Which effort level matches a 10,000-token thinking budget? The question shouldn't be answered by conversion. After a Claude API request moves from extended thinking (`budget_tokens`) to adaptive thinking on Claude 4.6 or later models or Claude Mythos Preview, the level is chosen by starting from the recommended effort levels and testing several against your own evaluations. The chosen level controls thinking depth and goes in `output_config.effort`, spelled `outputConfig.effort` in Java and PHP and `OutputConfig.Effort` in C# and Go.